**Q: Need a version floor for Claude Code auto-updates, plus OpenTelemetry headers that rotate. Which keys?**

For the floor, set `minimumVersion`. It keeps Claude Code's auto-updates from installing anything below the version you give. For the headers, set `otelHeadersHelper`, which generates rotating OpenTelemetry headers by using a command that you supply.

Neither key requires managed settings. Each can go in any settings file: the user file at `~/.claude/settings.json`, the project file at `.claude/settings.json`, the local file at `.claude/settings.local.json`, or the managed settings that an organization deploys.